**A cited passage isn't in the document: may the application ask again?**

Yes, within limits. If application code compares a Claude Managed Agents (beta) Q&A agent's quotations with the source text, using no model, and finds one that is not an exact match, it can return the answer to the same session. Retries stop after a few attempts. This is a model-free check, and it is not among the discouraged extra passes for single-question agents. Nor is an advisor, which the agent consults in the middle of its turn and which is decided on separately.